**Handling unexpected or unfamiliar run failures**

Code that reads failed runs from `GET /v1/deployment_runs`, the Claude API's beta Managed Agents endpoint, should allow for failures outside the specific types it knows. If a new `error.type` arrives that the client does not recognize, matching on `message` by itself is an available approach. For runs that failed through an unknown or unexpected cause, the API has a fallback variant whose type is `unknown_error`.